# How to check the hosting of an MCP Server Card

A Server Card is the JSON document that describes a remote MCP server before a client connects, and an AI Catalog is a domain's list of such cards at `/.well-known/ai-catalog.json`. The MCP Inspector web client, from version 2.21.0, can report on how either is served.

1. Start the Inspector and open the URL it prints.

   ```bash
   npx @modelcontextprotocol/inspector
   ```

2. Open **Server Card Hosting Checks**. With a Streamable HTTP or SSE server connected, choose **Run hosting checks** under **Connection Info → Server Card**. Without a connection, go to **Add Servers → Import from Server Card…** and switch the split button to **Check**. For a domain, the report covers the AI Catalog and the first 20 cards it lists; later cards are reported as skipped.

3. Read the groups in the **Checks** section, whose header gives the totals.
   - **Document:** Reachable (a plain `GET` returns 2xx), Schema, Media type and HTTPS. A `400`, `404`, `405`, `406` or `410` means no card is offered, and the rest is skipped.
   - **CORS preflight:** an `OPTIONS` request with an `Origin`, graded on Status, `Allow-Origin`, `Allow-Methods` and `Allow-Headers`.
   - **CORS on GET:** a `GET` with an `Origin`, graded on `Allow-Origin` and on `Expose-Headers` including `ETag`.
   - **CORS (this browser):** a real `fetch` from the Inspector page, testing whether the card and its `ETag` are readable.
   - **Caching:** `Cache-Control` of `public, max-age=3600`, an `ETag`, and a `304` on `If-None-Match` revalidation.
   - **Consistency:** differences from the live connection, skipped when nothing is connected.

4. Look under **Requests** for every request the run made.

The Inspector CLI's `server-card/check` runs the same checks, minus the browser group.